**Diagnosing a create call that used to work**

Suppose this Python call has been adding entries to a Claude Managed Agents memory store (beta) and now fails, where `store` is the store object:

```python
mem = client.beta.memory_stores.memories.create(
    store.id,
    path="/preferences/formatting.md",
    content="Always use tabs, not spaces.",
)
```

If reading and editing existing memories still succeed, and the agent's own file writes to unmapped paths are also failing, check how many memories the store holds. That pattern is how a store behaves at its 10,000-memory limit, which stops direct API creates and agent-created memories alike.